Markifact's X Ads (Twitter Ads) MCP is the component behind the X Ads by Markifact plugin in the Claude marketplace. Its listing says that it manages budgets, targeting and audiences for X Ads and pulls reports on them. Any change it makes, per the same listing, waits for the user's approval.